# Prompt Review: A Workshop Timeline from Slack to Apple Notes

A user submitted this prompt for Claude for Desktop on a Mac, with Slack connected and the "Read and Write Apple Notes" extension installed:

```text
My team's been chatting about a workshop in Slack. Read those
messages, research venue options nearby, and save a planning
timeline to my Notes.
```

**Keep: the direct reference to Slack.** No discussion is pasted in, which suits how Claude works. It connects to everyday tools through the Model Context Protocol (MCP), draws context from connected apps and writes organized results back, so copying and pasting between tools is unnecessary. The read, research and save sequence that works for Messages threads applies to other connected communication tools, Slack among them.

**Add: formatting instructions.** Apple Notes may call for a structure unlike that of an ordinary file. This addition addresses it:

```text
Use HTML breaks between lines and sections, abbreviate to keep
the note brief, and prioritize quick-reference information so
it is easy to view on mobile.
```

**Plan for: changes.** A saved note can be revised in a follow-up. When details shift, Claude can update what it wrote, as it does when a new text raises a party's guest count and the recipe and shopping list quantities need rescaling. A follow-up that states the new detail and asks Claude to update Notes does the job.

**Remember: permissions.** Each enabled connection extends what Claude can reach and where it can work. Claude still reads only conversations the user allows, and it saves only to connected apps when permission has been granted.